Ten seconds of silence in the terminal make a QA engineer at a payments startup suspect a hang. She is trying Anthropic's Python async tool loop tutorial for the Claude Messages API before wiring in a real test suite.

The pause is expected. The tutorial's slow tool, `run_tests`, is a stand-in that sleeps for 10 seconds in the background and returns a fixed summary. The program prints only Claude's `text` blocks. In a typical run with `claude-opus-5-6`, the model the program requests, Claude calls `run_tests`, waits for the outcome, and then reports the failed test. It waits either by calling the `wait` tool or by ending its turn, and it may first mention that the tests are running. The loop handles both ways of waiting, and the report's wording changes between runs.